Your own authorization service, also called a policy engine, controls access to self-hosted Claude Managed Agents in place of the built-in roles, and it must be updated before the servers move to 0.20.0. That release renames some actions and splits others into narrower ones. Rules written for the old names can silently grant more access than intended, since a rule that denies an old name doesn't deny the new one. Review rules that match by pattern as well: allowing every `list` action lets people read each other's memories in 0.20.0.